Diego, an engineer at a brewery, added a rule permitting his inventory server by name. Reading from the server works, but requests that write to it, which the environment had allowed before, now fail.

This follows from how Claude Tag's beta organization API defines Bundle Domains, the rules inside a Bundle that allow or block requests in the sessions that can use it. Allowing a named host covers only `GET`, `HEAD`, and `OPTIONS` by default. The rule also stops other methods that only the environment allowed. A `POST` to the inventory server that relied solely on the environment's permission is therefore stopped once Diego's rule exists.

Such rules are created with Create Bundle Domain, `POST /v1/organizations/claude_tag/bundles/{bundle_id}/domains`, and changed with Update Bundle Domain:

```
POST /v1/organizations/claude_tag/bundles/{bundle_id}/domains/{domain_id}
```

Anyone allowing a host by name should check whether sessions need methods beyond those three.